**Timeline of INC-2005, a fictional incident in the On-Call Kit**

INC-2005 is one of the invented incident threads that the On-Call Kit (GitHub repository anthropics/oncall-kit) keeps as test fixtures. It is stored at `test-fixtures/corpus/threads/INC-2005.md` and labeled "FICTIONAL — test fixture". Every name, date and number below belongs to the fiction.

- **05-23.** A change to the skip filter, which excludes tests from CI runs, over-matches. The number of executed tests falls by 9%. Pipelines remain green and no alert fires.
- **2026-05-26, 14:11.** Jordan Lee posts that a pull request is green although a test broken on purpose didn't run, and tags @ci-oncall.
- **Investigation.** Priya Shah checks executed-test counts, notes that nothing alerted, and confirms that the drop happened three days before. Shah calls it "a coverage gap, not a failure."
- **Cause found.** Shah identifies the 05-23 skip-filter change and begins reverting it.
- **The paging question.** Dan Kovac asks how the team was not paged. Shah answers that nothing failed: "we alert on failures, not on absence." Shah proposes tracking the executed-test count and adds the idea to the team's wishlist.
- **+58m.** The revert is merged, the executed-test count recovers, and Shah resolves the incident.

The revert repairs the immediate fault. The monitoring gap is only identified in the thread: tracking executed-count goes onto a wishlist, and the thread does not show it being built.